Parallel tool use is the Claude API behavior in which one assistant turn contains several `tool_use` blocks, each asking the application to run a tool. On Claude 4 and later models it happens by default when the request benefits from multiple tools, so no special instruction is needed to switch it on. Prompting still has an effect. For all Claude models, targeted wording makes parallel calls more likely, and a specific user message is one place to put that wording. It raises the odds and is not a guarantee.